# Questions and answers: the `async_tools` field when porting session code between SDKs

These questions come up when session-creation code for Claude Managed Agents moves from one language to another. Managed Agents is in beta and uses the beta header `managed-agents-2026-04-01`.

**What is the field called in my language?**
Async tools are chosen at the moment a session is created. The field is `async_tools`, except in four SDKs: Java and PHP spell it `asyncTools`, and C# and Go spell it `AsyncTools`.

**The ported code sends `null` for fields that it doesn't use. Is that a problem?**
For this field it is. A creation request containing `"async_tools": null` fails with status 400. There are two accepted ways to ask for a session with no async tools: leave the field out of the request, or send the explicit value shown in this fragment of the request body.

```json
"async_tools": {"type": "disabled"}
```

**What does the response show if I leave the field out?**
It has `{"type": "disabled"}`, the same as when the request sets that value.

**The field is spelled correctly, but creation returns `is not available for this session`. Is the port broken?**
That message, which arrives as a 400 with the error code `async_tools_unsupported`, concerns availability. Anthropic doesn't offer async tools to the caller or for this session's configuration, or it has stopped offering them. Drop the field to get a session without async tools, or contact support.

**Would that withdrawal affect sessions that the old code already created?**
No. When Anthropic stops offering async tools for new sessions, the sessions that already exist keep them.